**Why Claude Desktop on 3P might try to load claude.ai on Linux**

An app that disregards the user's local configuration, drops its inference provider and attempts to load claude.ai can be the result of an incomplete managed file. Claude Desktop on third-party (3P) behaves this way on Linux if an administrator adds the keys for turning off connections to Anthropic and nothing else. The file in question is `/etc/claude-desktop/managed-settings.json`, and those keys must not stand alone in it.